**Confirming that an organization event can be trusted**

A server that receives events about a Claude API organization, such as an encryption key that stopped working, should not act on one until its signature has been verified. Anthropic's organization webhooks (beta) support this by conforming to Standard Webhooks, so you can pick whichever library implements that specification. Give the library the signing secret created with your endpoint. The signature itself arrives in the `webhook-signature` header, and each delivery also includes `webhook-id` and `webhook-timestamp`.